**I ignored the Claude Enterprise domain claim notice and the deadline passed. What happens to my personal account?**

It closes and will be deleted along with its data, per Anthropic's data retention practices. You get an email with a link to download your data, minus your artifacts and the original files you uploaded. Claude for Teachers and FERPA-covered accounts don't get this link.

Download the file immediately, since the link expires after 24 hours and may work only once. It opens only while you're signed in to Claude with the same email address, so sign in to your organization through single sign-on (SSO) first. If the link has expired or won't open, contact Support; an Owner of your organization may need to reach out for you.